**Managing schedules through Zoom Scheduler**

Inserting a schedule means sending POST to `/scheduler/schedules`, whose operation ID is `insert_schedule`, while GET on that path lists schedules as `list_schedules`. A particular schedule is addressed as `/scheduler/schedules/{scheduleId}`. There, GET is `get_schedule`, PATCH is `patch_schedule` and DELETE is `delete_schedules`, with a plural ending. The partner-built Zoom plugin's inventory files all five under the schedules tag of the Zoom Scheduler API.